**Setting boundaries on token usage in Claude Code loops**

The Claude Code team defines loops as agents repeating cycles of work until a stop condition is met. In "Loop engineering: Getting started with loops," published June 30, 2026, Delba de Oliveira and Michael Segner argue that loops need clear boundaries if their token usage is to be managed. Five of their recommendations concern how a loop is designed.

The first is about fit. A primitive is a Claude Code building block such as `/goal`, `/loop` or `/schedule`, and the authors advise choosing the right primitive and model for the job. Smaller tasks do not need multiple agents or loops, and some tasks can run on cheaper and faster models.

The second concerns the finish line. Success and stop criteria should be clear, and the user should be specific about what done looks like. The stated aim is for Claude to arrive at the solution "sooner (but not too soon)."

Scale is the subject of the third. Dynamic workflows, a Claude Code feature for orchestrating agents that the article marks as a research preview, can spawn hundreds of agents. The authors therefore recommend a pilot before a large run, with usage gauged on a smaller slice of the work first.

The fourth separates reasoning from deterministic work. Running a script is cheaper than reasoning through the steps, so deterministic work belongs in scripts. Their illustration is a PDF skill that ships a form-filling script, which Claude runs each time instead of re-deriving the code.

Frequency comes last. A routine, which is a loop moved to the cloud with `/schedule`, should not run more often than needed. Its interval should match how often the thing being watched changes.